**Caching a whole tool set with one marker**

An application that sends the same tool definitions on each Claude Messages API request can have them cached together as one prefix. Marking each tool is unnecessary: one breakpoint on the final tool covers that tool and all those defined before it. The marker is the prompt caching field `cache_control`, written at the top level of the tool object rather than inside `input_schema`. The last entry of `tools` then looks like this:

```json
{
  "name": "get_time",
  "description": "Get the current time in a given time zone",
  "input_schema": {
    "type": "object",
    "properties": { "timezone": { "type": "string" } },
    "required": ["timezone"]
  },
  "cache_control": { "type": "ephemeral" }
}
```